A developer at a podcast hosting company set up a link between claude.ai and an internal analytics server during an early trial. Now asked to bring it to a current release, she opens its page in claude.ai and cannot find a **Connect tokens** section.

That absence identifies the kind of MCP tunnel she has: a research preview tunnel. Any one of three signs on the tunnel's page points to this:

- It shows a **Beta** badge.
- It shows **Beta token**.
- It has no **Connect tokens** section.

Research preview tunnels have a migration path of their own in Claude Enterprise. Anthropic describes it in the guide "Upgrading from research preview", and that is what she should read first. A separate procedure, "Upgrade to a new release", covers moving an install to a later release.